All model traffic at an online furniture retailer passes through a proxy service that the company's platform team runs. The retailer's product-description agents use a server it hosts, pointed at that service. A developer wants to move the agents to a Claude model newer than the server and wonders whether new models have a special procedure.

With this setup they follow the ordinary one. A self-hosted Claude Managed Agents server with `inference.provider` set to `gateway` sends model calls to a model gateway that the customer runs. Every model used that way is added to `model_map`, and a model newer than the server's release is added there too.

She adds the model to `model_map` in the settings file and restarts the servers. The `model_id_overrides` step for newer models belongs to the `vertex` and `foundry` providers, so `model_map` is the setting for her case.